**Since Claude pads images, don't I have to subtract a margin from every point it returns?**

No offset is needed, because padding doesn't shift the coordinate origin. Once you've resized an image to fit the model's limits, send it without adding padding yourself; Claude takes care of that. Ask explicitly for pixel coordinates, for example: "Return the click point for the Submit button as `[x, y]` in pixel coordinates." The values that come back apply directly to the image you sent.

Should you want normalized values, divide by the width and height of that sent image. The original image's dimensions and the padded dimensions are both the wrong divisors.